While watching his new agent investigate a slowdown, a data engineer notices that the tool calls scrolling past carry two different labels. He wants to know which ones are executing on his own machine.

In the dashboard of Anthropic's Ship Your First Managed Agent workshop, the label tells him where a call runs. A call marked `sandbox` runs in the agent's cloud container. A call marked `local` runs on the participant's laptop, inside the `handle_tool()` function.

The `local` calls are the custom tools, whose handlers return data from `metrics.json`, `deploys.json` and `diffs/`. The log file `app.log` is searched in the sandbox instead. To see how a `local` call was answered, he reads `handle_tool()` in his own copy of the project.